**The Server-side Auto mode checks switch in the Enterprise Admin Console**

The **Server-side Auto mode checks** switch in the Enterprise Admin Console controls `inferenceGatewayAutoModeServerChecks` for Claude Desktop devices whose LLM gateway settings the console holds. Open **Organization settings** and go to the **Connection** page under **Desktop 3P** to find it. If the switch is off and its row shows **Reset to default**, the console already stores the setting as off. If it shows off without that label, turn it on and then off. Click **Save changes** afterward.